Moving an existing member from one Claude Enterprise group to another means a removal from the first group and an addition to the second. The member scopes do not grant this; the Enterprise Admin API key needs `write:rbac_groups`, which also creates, renames, and deletes groups. Confirming afterward who belongs to each group is a read operation in Admin API user management, authorized by `read:rbac_groups`.